**Seeding, auditing and exporting an agent's memory**

A retailer running a shopping agent may already know a customer's size and want the agent to start with it, may want to review the notes the agent saved, or may want a copy of everything in its own systems. All three are possible in Claude Managed Agents because a memory store (public beta) is open to the application as well as to Claude. The agent works on the store's text files from within a session, while the application reads and writes those identical files, with full access, through the REST API.